Description is one half of the Description-Discernment loop, the cycle of prompting and judging taught in Claude Academy's "AI Fluency for K-12 Educators" course. It means communicating the vision so the model can act on it. In practice, a teacher doing Description says what good looks like, using clear, specific prompting that turns the teacher's vision into terms the model can work with. Its partner skill, Discernment, judges the response that follows.